Hana teaches a systems course and resets student sandboxes with Claude Code inside throwaway VMs. After changing the launch script so deletions would stop waiting on her, she saw a new startup line and wondered whether it was an error. It contained this text:

```
is set, so dangerous rm commands can run without a prompt
```

This is Claude Code confirming that `CLAUDE_CODE_EVEN_MORE_DANGEROUSLY_SKIP_PERMISSIONS` was picked up. In `bypassPermissions` mode, Bash `rm` and `rmdir` commands on critical paths, such as the working directory, can go through unprompted after managed settings and plugin hooks have finished loading. If removals still get a prompt or denial, something else is keeping it on, for example a deny or ask rule on Bash.

The variable needs v2.1.311 or later and lets even `rm -rf ~` run unasked, so it belongs only in isolated environments she can afford to lose.